**Cleaning up dependencies after moving to `anthropic` 1.x. Do I list `httpx2`, `httpx`, both, or neither?**

Let your own imports decide. The `anthropic` Python SDK 1.x uses `httpx2`, the maintained fork of `httpx`, and brings it in transitively, meaning it gets installed as a dependency of `anthropic`.

- If any of your modules imports `httpx2` directly, declare it, for example as `httpx2>=2.0`. Direct imports should be declared even though the package arrives with the SDK.
- If your code still uses `httpx` for something other than the SDK, such as calls to another service, keep `httpx` declared.
- If `httpx` was there only for the SDK, drop it.

A project that imports `httpx2` for SDK objects and `httpx` for other services lists both.